**Our raw HTTP wrapper for the Claude API uses an organization-wide key, so I made it attach `anthropic-workspace-id` to every outgoing call. We're about to route Admin API calls through the same wrapper. An org-scoped key always needs that header, right?**

Not on the Admin API. The `anthropic-workspace-id` header, which carries a workspace ID of the form `wrkspc_...`, is required for a key scoped to the whole organization, but Admin API requests refuse it. Leave it off those calls even though your key is organization-wide.

Make the header conditional in your wrapper. A Messages request to `https://api.anthropic.com/v1/messages` with the organization-scoped key should include `anthropic-workspace-id: wrkspc_...`, and an Admin API request should be built without that header.